**`tool_reference` for computer use and browser use (Claude API, beta)**

A `tool_reference` names a tool that the request already declares in `tools`, instead of spelling out its definition. For two tools it is the only way to add them mid-conversation: during the `inline-tools-2026-09-15` beta, neither the computer use tool nor the browser use tool can be supplied inline as a `tool_definition`. Declare the tool in `tools` first, then point a `tool_addition` block at its name from an appended `system` message.

```python
{"role": "system", "content": [
    {"type": "tool_addition",
     "tool": {"type": "tool_reference", "name": "<name declared in tools>"}},
]}
```